**How the Claude Code Managed Settings API writes settings**

The Claude Code Managed Settings API (beta) replaces the settings stored for a configuration with the settings that a request sends. A script that copies a setting into Enterprise group configurations and the catch-all (the configuration for members who match no group configuration) therefore needs one request per configuration. Each request carries that configuration's full settings, with the copied setting included. The API needs an Admin API key, which only the Primary Owner can create.